Owen teaches a programming bootcamp and is troubleshooting a student's setup. He needs a quick view of which add-ons are installed in Claude Code and which are switched off, without clicking through tabs.

Inside an interactive terminal session, `/plugin list` (alias `ls`) prints the marketplace-installed plugins inline, each with its version, scope and status. A filter flag narrows the output to a single state:

```text
/plugin list
/plugin list --enabled
/plugin list --disabled
```

One entry on the student's machine is marked `run /reload-plugins to apply`. That mark appears on a plugin whose enable state hasn't been applied yet. Running `/reload-plugins` applies pending plugin changes to the running session without a restart.